**Test specification: mocked Claude API responses for a Linked billing client**

Scope: a back end that uses Linked billing, the Claude Platform OAuth beta feature that charges Claude usage to a customer's own Claude organization. The `billing_policy` field carries the choice of payer, and requests that send it include the `user-profiles-billing-2026-10-01` beta header. These tests run against mocks, since testing is the app's own usage and must not be billed to a customer.

**Case 1: mixed message batch.** The mock receives three batch requests, one of which is marked for the customer. It returns an `errored` result with an `invalid_request_error` for that request and normal results for the other two, which mirrors the API's handling of each request separately. Assert that the client keeps the two good results and doesn't discard the batch.

**Case 2: cost ledger after Case 1.** The refused batch request costs nothing to either party. Assert that the ledger records no charge for the customer and none for the app's organization on that request.

**Case 3: code execution billed to a customer.** The mock receives a Messages API request that bills a linked customer and uses billable code execution features. It answers with a 400, as the Claude API does for this combination. Assert that the client reports the error and doesn't resend the same body.

**Case 4: token counting.** Send two requests to a mocked `/v1/messages/count_tokens`, both with the beta header and only one with `billing_policy`. The endpoint ignores the field, so the mock treats the two alike. Assert that the client doesn't read a successful count as proof that the customer can be billed.